**Reviewing a pull request that adds a beta header "so the prompt cache lasts an hour." Should I approve it?**

Ask the author to take that header out. The 1-hour cache duration for prompt caching on the Claude Platform did once need a beta header, which is likely where the idea came from, but Anthropic dropped the requirement on August 13, 2025. As of that date, the 1-hour duration could be used with no beta header. The change concerned the 1-hour cache duration only, so check separately whether any other feature in the same request depends on a beta header of its own.